Rosa's CEO wanted AI-powered search added to their help portal, and Rosa suspected nobody had checked what users were struggling with. She wondered whether an assistant would simply go along with the idea.

The README of Anthropic's Product Management plugin illustrates `/brainstorm` with this very question, and in the illustration the command asks about the underlying problem first:

```
You: /brainstorm Should we add AI-powered search to our product?
Claude: Before we jump to AI search — what problem are your users hitting with search today?
```

When the user cites "can't find X" support tickets as the #2 category, the example reply calls it "a discovery problem, not necessarily a search technology problem." The illustrated workflow then generates 5 distinct approaches, ranging from better taxonomy to AI search to guided navigation. It ends by challenging assumptions and suggesting the cheapest experiment to test the riskiest one.